# Troubleshooting redaction in the self-hosted Agent Proxy

These entries cover surprises after you turn on redaction in Claude Code's self-hosted Agent Proxy. Redaction affects *checks*, the request descriptions that the proxy sends to Anthropic before forwarding a session's request. A header value stays out of a check when you redact or strip it, and query values can be redacted on a best-effort basis.

**A Claude Tag bundle rule no longer blocks requests.**
See whether the rule compares a value that you now redact. A bundle rule that blocks requests by comparing a value stops matching once that value is redacted.

**The destination still receives the real value.**
This is expected. The request that the proxy forwards keeps its original values. When the destination is one of Anthropic's own hosts, the real values reach Anthropic or the provider that serves the site. A third-party provider serves `code.claude.com/docs`, for example.

**A value in the URL path still appears in checks.**
Request paths are outside the reach of redaction.

**A value in a GitHub request reached Anthropic.**
In sessions that use Anthropic-managed git, which is the git access that claude.ai sets up for a session, the proxy relays GitHub traffic to Anthropic, and redaction doesn't apply to that traffic. Parts of it can also be kept. For sessions in Claude Tag, and the sessions and Claude Tag routines they start, Anthropic can keep network events for requests through the proxy, on a best-effort basis. An event for relayed GitHub traffic includes up to the first 4 KB of the request body and up to the first 4 KB of the response body.